**Session state is the server's headache, right? I figured MCP client authors weren't affected.**

Client authors were affected as well. SEP-2575, the Model Context Protocol (MCP) proposal created on 2025-06-18, listed a client-side burden next to the server-side one. Under stateful MCP, client developers had to write complex code to manage a persistent connection. They also had to handle network failures, which the proposal called inevitable, and the reconnections that follow. That work included logic to resynchronize state after a disconnect. SEP-2575 counted this under increased implementation complexity, one of its three problems with statefulness, alongside scalability and fault tolerance.